**Q: Strange one. Access Transparency just reported a view of a Claude API message that we sent before our enrollment date. Does that mean all of our older data is covered?**

Don't conclude that from one event. Access Transparency, which logs views of your content by Anthropic personnel to the Compliance API Activity Feed, covers human access to content written to the Claude API on or after your enrollment date. Events might also appear for content written earlier, as yours did, but retroactive coverage is not guaranteed. The absence of events for other pre-enrollment messages therefore proves nothing about them. Treat your enablement date as the start of reliable coverage, allowing for a delay of up to 2 hours after enablement before content is covered.